**Q: How do I tell a web-search trial record from a real registry record in Clinical Trial Forecast output?**

Check the record's "source" value. In a run with no registry connector and no web fetch, Anthropic's Clinical Trial Forecast skill has Claude write a record built from web search in the trial_record shape, which reference/schemas.json defines, with this label:

```json
"source": "web search (not the registry)"
```

The record carries the usual "fetched_at" timestamp too. It also includes "field_sources", which lists, for each field that Claude filled, the URL or URLs that state the value. Each filled field can therefore be traced back to the page that supplied it.